**"Making Them Yours" in the knowledge-work-plugins README**

The README of Anthropic's knowledge-work-plugins repository, a collection of role-specific plugins built for Claude Cowork and compatible with Claude Code, names four ways to customize the plugins. "Swap connectors" means editing `.mcp.json` to point at your own tools. "Add company context" means putting terminology, org structure and processes into skill files. "Adjust workflows" means changing skill instructions to match the team's practice. "Build new plugins" means creating plugins for roles and workflows that Anthropic has not yet covered.